**Two scripts write to one file**

Picture two scripts that each make a call to update the same file. Sharing a file doesn't keep those calls apart, and they may be in progress simultaneously. They may equally run at separate times, because the API makes no promise of overlap for any pair. This is how calls behave in a Claude Managed Agents session that uses async tools, a beta feature.